**Briefing: the Honeybadger plugin in the Claude marketplace**

Honeybadger appears in the Claude marketplace as a plugin for three kinds of work done from an AI assistant: investigating production errors, querying logs, and managing dashboards and alarms. The listing has an "Add to Claude" button.

**What it is.** The listing identifies the plugin as Honeybadger's official MCP server, which offers the assistant a set of named tools for working with a Honeybadger account. Its stated purpose, in the listing's words, is that it "gives your AI assistant the production context it needs to debug issues."

**What an assistant can do with it.** The described capabilities fall into three groups:

- *Investigating errors.* The assistant can search errors, inspect stack traces, and identify affected users.
- *Querying data.* Logs and events are queried with BadgerQL.
- *Managing monitoring.* The assistant can manage dashboards, alarms, and check-ins.

The first two groups concern finding out what happened in production. The third concerns objects kept in the Honeybadger account.

**Access to the account.** A user chooses how much access the server receives, and the listing names two levels: read-only access and read/write access. Both apply to the user's Honeybadger account. A team adding the Honeybadger plugin to Claude therefore has a choice to make between an assistant that only reads from the account and one that may also write to it.